**System prompt and system card: two similar names in the Claude Sonnet 5 literature**

Anthropic publishes two documents about Claude Sonnet 5 whose titles both start with the word "system". Newcomers to Claude Platform may take them for one document, but they differ in subject and in location.

The first is the system prompt page. It reproduces the system prompt that Claude Sonnet 5 uses on claude.ai and in the Claude apps. It sits among the release notes in the Claude Platform docs, at https://platform.claude.com/docs/en/release-notes/system-prompts/claude-sonnet-5. Its scope is stated in terms of those products, so a reader who cites it should name claude.ai and the Claude apps as the setting.

The second is the system card. Its subject is the safety evaluations for Claude Sonnet 5, together with the deployment decisions made for the model. Both topics belong to the same document, and a reader interested in either one opens the card. Unlike the system prompt page, the card is hosted on anthropic.com, at https://www.anthropic.com/claude-sonnet-5-system-card.

The addresses themselves help to keep the pair apart. A URL on platform.claude.com with `release-notes/system-prompts` in its path leads to prompt text, while the URL on www.anthropic.com ending in `system-card` leads to evaluations and decisions.

Consider a student writing a report on Claude Sonnet 5 (model ID `claude-sonnet-5`, released June 30, 2026). One paragraph quotes the system prompt the model runs with on claude.ai, and its footnote should point to the system prompt page. Another paragraph summarizes how the model was evaluated for safety and what was decided about deploying it, and that footnote should point to the system card. Using a single citation for both paragraphs would leave one of them unsupported.